Most work does not live in one application, and a task that starts as an email can end as a slide deck. A person might triage a message in Outlook, draft a memo in Word using a team template, build the analysis behind it in Excel and present the result in PowerPoint. Doing all of this in a single conversation, without explaining the job again in each app, is possible with Claude for Microsoft 365, which carries the full conversation context across all four apps.